Image input on the Claude API takes a single frame from an animated GIF, the first one, and uses none of the later frames. Anthropic's cache duration measurement shows the effect on tokens. Its 20-issue triage job contained one animated GIF, and for the Claude Sonnet 5.5 runs of September 24, 2026, that file was sent as a PNG of its first frame. The PNG and the original GIF counted as the same number of input tokens.